# Code review: a provisioning script for service account membership

A pull request adds this call to the Claude API's beta Create Service Account Workspace Member endpoint. The author's description says that the script runs on every deployment and that `ANTHROPIC_API_KEY` is filled with the team's Admin API key.

```bash
curl https://api.anthropic.com/v1/organizations/workspaces/$WORKSPACE_ID/service_accounts \
    -H 'Content-Type: application/json' \
    -H 'anthropic-version: 2026-10-21' \
    -H "Authorization: Bearer $ANTHROPIC_API_KEY" \
    -d '{
          "service_account_id": "svac_01SDCCSbTxrXDpWc1phhtcfK",
          "workspace_role": "workspace_admin"
        }'
```

**Blocking: the bearer token.** The command is well formed, but the value behind the variable is wrong. This endpoint does not take Admin API keys. The bearer token has to be an OAuth access token with the `org:admin` scope.

**Needs a decision: repeated runs.** Once the account is an explicit member of the workspace, each further call overwrites its `workspace_role` with the value in the request. If someone changes the account to another role between deployments, the next run sets it back to `workspace_admin`. Please confirm that this is intended.

**Approved: the request shape.** `$WORKSPACE_ID` fills the `workspace_id` path parameter, which identifies the target workspace. The body holds the endpoint's two parameters: `service_account_id`, the tagged ID of the account being added, and `workspace_role`, the role to assign in that workspace.

**Approved: the headers.** `anthropic-version` is a string and is optional. The script omits `anthropic-beta`, an array of `AnthropicBeta` values, which is fine because that header is optional too.